Managed Agents endpoint limits are counted for each organization and come in two sizes. Claude Managed Agents, which is in beta, sorts its endpoints by what a request does. Create endpoints, such as those for agents, sessions and environments, accept 300 requests per minute. Read endpoints, such as retrieve, list and stream, accept 1,200 requests per minute. An organization's spend limits and usage-tier rate limits apply as well.